**`None` values in `match` when blocking with the Claude Tag Python SDK**

`match={"ports": None, "methods": None, "path_patterns": None}`, paired with `action={"type": "block"}`, converts a Claude Tag allow entry into a block entry for every request to its hosts. Naming the three fields also meets the rule that a switch between allow and block must send them.

```python
client = anthropic.Anthropic()

domain = client.beta.organization.claude_tag.bundles.domains.update(
    "apr_01Tk7mWb4XcQ9dF2yLs8Vn3e",
    bundle_id="capp_011CZkZjLP1cWxj5EtMmdgbq",
    match={"ports": None, "methods": None, "path_patterns": None},
    action={"type": "block"},
)
```

The Claude Tag API is in beta, for Claude Enterprise organizations only.